**The history's last message already has a "running" result for a call, and now that call is done. Append or overwrite?**

Look at what follows those results. In an async tool loop on the Claude Messages API, a slow call first gets a running result and later a final one. If no response from Claude comes after the last results, new results belong in that same `user` message, and a newer result for a call replaces the older one there. So in your case, where the results message is last, overwrite the running entry with the final result.

A fresh `user` message is added only when a response from Claude follows the last results. Anthropic's async tool loop tutorial handles both paths in a single results helper.